**Do I have to build the agent somewhere else first, then come back and wire in my tunneled MCP server?**

No, one dialog box does both. For Claude Managed Agents, open the Sessions page in the Claude Console (`platform.claude.com/sessions`), select the workspace that holds the tunnel in the sidebar's workspace picker, and click **Create session**. In the **Agent** dropdown menu, choose **Create new agent** and fill in **Name**. This dialog box can add MCP servers only to a new agent, so an agent built earlier wouldn't work here. Add the tunneled server under **MCP servers**, and when you click **Create session** in the dialog box, the Console saves the agent and opens the session. MCP tunnels are in research preview on Claude Platform.